**Staff upload documents from partner companies too. Can my Inference hooks server see which tenant a Purview label belongs to?**

Often it can, through `entra_tenant_id`. In a file frame (the request for an upload under file checks, a beta feature for Claude Enterprise organizations), each Microsoft Purview Information Protection label in `sensitivity_labels.labels` has this form:

```json
{
  "type": "mip",
  "label_id": "33333333-3333-3333-3333-333333333333",
  "entra_tenant_id": "44444444-4444-4444-4444-444444444444"
}
```

`label_id` is the label's GUID, and `entra_tenant_id` is the GUID of the tenant that the label names. Both are lowercase and have no braces. The tenant field is `null` when the label doesn't name exactly one tenant as a GUID. A label is only text in the file, so anyone who can edit the file can change it.